# Design note: the event client for a Claude Managed Agents chat service (Python)

This note records four decisions for a Python service that relays user messages to a Managed Agents session, one run of a stored agent, and displays what the agent produces.

**Receiving output.** The service streams. `GET /v1/sessions/{id}/events/stream` delivers server-sent events (SSE) and is the primary means of getting agent output as it happens. We use the SDK's `sessions.events.stream()` and `sessions.events.list()` in preference to hand-rolled HTTP.

**Connecting.** A reopened stream replays nothing. One routine therefore handles both the initial connect and all reconnects: it opens the stream first, then fetches `GET /v1/sessions/{id}/events`, drops duplicates by event ID, and only then continues normal handling.

**Sending input.** The service doesn't hold messages back until a reply arrives. A session accepts events while it is `running` or `idle`, queues them and processes them in order. Two states need separate handling because they accept settle events only: `stop_reason: requires_action` (where a `user.message` is a 400 unless the session has async tools) and `budget_reached`.

**Deadlines.** HTTP-library timeouts are not treated as wall-clock caps. Both `timeout=(c, r)` in `requests` and `httpx.Timeout(n)` are per-chunk read timeouts, and each arriving byte resets them, so a connection that trickles data can block indefinitely. Any remaining raw-HTTP polling tracks elapsed time in the loop and exits explicitly:

```python
import time

def poll_until(poll_once, limit_seconds):
    deadline = time.monotonic() + limit_seconds
    while True:
        if time.monotonic() >= deadline:
            raise TimeoutError("polling deadline passed")
        if poll_once():
            return
```

Here `poll_once` is our own function, which makes one request and returns true when the work is finished.